Before booking a pairing session with a colleague, a developer at a costume-rental shop writes down what would stop them from putting the shop's styling assistant under a company-held key.

For customer-managed encryption keys (CMEK) on Claude Platform on AWS, three of the starting requirements concern the organization and the person doing the work:

- CMEK is turned on for the organization.
- The user has the **Admin** role in the Claude Console.
- The user can create AWS KMS keys and set key policies, which means `kms:CreateKey` and `kms:PutKeyPolicy`.

The account matters for the third item. Those two permissions must apply in the AWS account that hosts the organization. She confirms that she is a Console Admin and that CMEK is on, finds that she can create keys but not set their policies, and requests `kms:PutKeyPolicy` first.